**Using the MCP connector without giving up other betas (Python)**

The limit of one connector version per request doesn't shut out unrelated beta features. A Claude API call can enable the MCP connector (beta), which talks to remote Model Context Protocol servers, together with betas for other features. In the Python SDK, each name is a separate string in the list handed to `client.beta.messages.create`:

```python
betas=["mcp-client-2026-11-21", "inline-tools-2026-09-15"]
```

Over raw HTTP, those names travel joined by commas in the `anthropic-beta` header.